`# PDF Processing` is the title of an example `SKILL.md` body, the main instructions of an Agent Skill on Claude Platform. Its `## Quick start` section shows Python text extraction with pdfplumber, and a closing Markdown link sends advanced form filling to a separate bundled file.

````markdown
# PDF Processing

## Quick start

Use pdfplumber to extract text from PDFs:

```python
import pdfplumber

with pdfplumber.open("document.pdf") as pdf:
    text = pdf.pages[0].extract_text()
```

For advanced form filling, see [FORMS.md](FORMS.md).
````